**What's switched off on a fresh self-hosted Managed Agents install?**

*Just finished installing the server and I'm about to script the creation of all our agents. Anything to turn on first?*

Five features are off after you install a self-hosted Claude Managed Agents server, and each needs a server setting:

- MCP servers
- Git repositories
- Web tools
- Environment variable credentials
- The Files API

Set up whichever ones your application uses before you create its agents. The order matters for your script: an agent that names an MCP server can't be saved until MCP servers are set up. Web tools can also fail quietly, since agents with the default toolset run without them and return no error until setup is done.